`computer_toolset_20260801` is the computer use tool version to send on Claude Models on Google Cloud (Anthropic managed) when the model is Claude Fable 5.2, Claude Mythos 5.2, Claude Opus 5.6 or Claude Sonnet 5.6. All four reject `computer_20251124` on that platform. Computer use itself is supported there. Apart from these known rejections, the set of tool versions that the platform accepts is unconfirmed, so test a version before depending on it.